# Worked Example: A First-Grade Story-Problem Request in Claude for Teachers

Suppose a teacher writes, "I teach in Texas. Plan a lesson on addition and subtraction story problems." The request calls for `k12-lesson-plan-creation`, the skill in Anthropic's anthropics/k12-teacher-skills repository that builds classroom-ready, standards-aligned plans. Because the subject is math, the skill loads `references/math.md`. Its instructions apply as follows.

**State.** "I teach in [state]" is a listed signal, alongside a plain state name or codes such as TEKS, SOL, OAS and CA-CCSS. Texas is stored, passed as the jurisdiction in the Knowledge Graph standard lookup, and its framework overrides the CCSS default.

**Missing information.** The question priority is grade level, topic, curriculum if not inferable, and state if not inferable. The topic and state are known, so grade level is the first gap. The teacher answers first grade. The 45–60 minute length and universal access design are applied without asking.

**Design.** Assume no Illustrative Mathematics signals appear, so the K–2 CGI (Cognitively Guided Instruction) rules for lessons that are not IM-confirmed apply:

- Explore contains at least one start-unknown problem and one change-unknown problem, where the missing quantity is the starting amount or the change.
- Since this is an add/subtract story-problem standard, the set spans add-to, take-from, put-together/take-apart and compare.
- Students attempt problems before any strategy is modeled.
- A tape diagram, number bond or drawing is printed on the worksheet or anchor chart, not merely offered.
- The exit ticket targets start-unknown or change-unknown.